**`client.Beta.Sessions.New`, `Get` and `Update` in the Anthropic Go SDK**

`client.Beta.Sessions.New` creates a session with POST /v1/sessions. `client.Beta.Sessions.Get` calls GET /v1/sessions/{session_id}, and `client.Beta.Sessions.Update` calls POST /v1/sessions/{session_id}. All three are beta methods in the Anthropic Go SDK, and all three return the Managed Agents session type `*anthropic.BetaManagedAgentsSession`. Only `Get` and `Update` take a `sessionID` string after the context.

```go
client.Beta.Sessions.New(ctx context.Context, params anthropic.BetaSessionNewParams) (*anthropic.BetaManagedAgentsSession, error)
client.Beta.Sessions.Get(ctx context.Context, sessionID string, query anthropic.BetaSessionGetParams) (*anthropic.BetaManagedAgentsSession, error)
client.Beta.Sessions.Update(ctx context.Context, sessionID string, params anthropic.BetaSessionUpdateParams) (*anthropic.BetaManagedAgentsSession, error)
```